**The `Trusted devices now required` message**

A member of a Team or Enterprise organization whose running Claude Code session shows `Trusted devices now required` should start a new Remote Control session, and connecting to it takes an enrolled browser, phone, or desktop app. Older sessions can drop off Remote Control this way, and they aren't fully protected while they last. The cause is an organization-wide change by an Owner at claude.ai/admin-settings/capabilities, under **Organization settings > Capabilities > Remote sessions**: the **Require trusted devices** toggle.